# Questions and answers: which Claude Agent SDK result fields are summed?

**Why can one `query()` call produce several result messages?**
In streaming input mode every user turn emits one. In single message input mode, background work still running after the final turn, such as a subagent, can add another.

**Should output tokens be summed over those results?**
Yes, for a main-loop figure. The `usage` field on a result covers the main agent loop for that result's turn only, so TypeScript code adds them all:

```typescript
if (message.type === "result") {
  resultOutputTokens += message.usage.output_tokens;
}
```

**Does the same hold for `total_cost_usd`?**
No. It is the call's running total, so later results already include earlier ones. In single message input mode, keep the last nonzero value; a crash can leave a zeroed result that must not replace it.

**How does that look for sequential, independent calls in TypeScript?**
Reset a variable per call, overwrite it, and add it once the `try`/`catch` has finished:

```typescript
let callCost = 0;
try {
  for await (const message of query({ prompt })) {
    if (message.type === "result" && message.total_cost_usd > 0) {
      callCost = message.total_cost_usd;
    }
  }
} catch (error) {
  console.error(`Call failed: ${error}`);
}
totalSpend += callCost;
```

**What is the Python version?**
The structure matches, with a truthiness test in place of `> 0`:

```python
call_cost = 0.0
try:
    async for message in query(prompt=prompt):
        if isinstance(message, ResultMessage) and message.total_cost_usd:
            call_cost = message.total_cost_usd
except Exception as error:
    print(f"Call failed: {error}")
total_spend += call_cost
```

**When does adding per-call costs stop being correct?**
Both snippets assume calls made without `resume` or `continue`. On Claude Code v2.1.277 or later, a resumed session's results include earlier spend, and the latest result alone gives the total. Every such cost is a client-side estimate.